# Worked plan: a catalog cleanup with more calls than anyone can review

An online shop wants an agent on Claude Managed Agents (beta) to tidy product listings through an MCP server. The server offers tools to read listings, edit descriptions, permanently delete listings and pay suppliers. The run is long and mostly unattended.

**Step 1: accept that a person cannot approve every call.** This is the case the `auto` permission policy exists for. The server checks each call and allows it, denies it or pauses it for approval.

**Step 2: name the tools that get `auto`.** Set it individually in the MCP toolset's `configs` for the read tool and for the description editor, whose changes the shop can undo. Set `always_ask`, which holds a call for approval, in `default_config`. Any tool the MCP server adds next month has no policy of its own, so it waits.

**Step 3: pull out the exceptions.** Permanent deletion cannot be undone, so it gets `always_ask`. The supplier payment tool moves money, so it gets `always_ask` and a person approves every call. `auto` cannot stand in for that person: it is not a human checkpoint, and text in a listing the agent read earlier can influence how the server evaluates a later call.

**Step 4: surround `auto` with four controls.** Use limited networking, a key with narrow permissions, a budget, and an alert on idle sessions.

**Step 5: plan for pauses.** A paused session waits indefinitely. The shop's client must answer paused calls or interrupt the session. If the session uses async tools, the agent's other work continues while one call waits for approval.